Typing an approval into the merchant portal's chat does not, by default, apply a staged restock, listing fix or promotion in the ACME retail demo from anthropics/commerce-agents. Under the default, the change goes through when the button on its preview card is pressed. To let a chat approval apply it, set `MERCHANT_REQUIRE_HOST_APPROVAL=0`.